Koko's digital safety plan, one of the crisis resources offered in Claude, is a short personal plan for getting through moments when thoughts of suicide or self-harm come up. It is currently available in nine languages: English, German, Spanish, French, Italian, Portuguese, Russian, Japanese and Chinese. More languages are added regularly, so the list may grow beyond these.